Whether setup of Anthropic's legal-clinic plugin starts, resumes or is skipped depends on the clinic's context file, CLAUDE.md. A fully populated file means the clinic is configured, and only `--redo` reopens the interview. Leftover `[PLACEHOLDER]` markers without a pause comment bring an offer to start fresh or pick up where the placeholders begin. The comment `<!-- SETUP PAUSED AT: -->` brings an offer to resume at the paused part, and a missing file starts the interview. These four branches make up the cold-start check in the claude-for-legal cold-start-interview skill.